**Can I hand `ant` a token I already fetched?**

*Shell script has a Google access token in a variable. Looking for the flag to pass it when calling Claude Models on Google Cloud (Anthropic managed).*

No such flag exists. With this offering, the `ant` CLI always gets its token from Application Default Credentials (ADC), Google's standard credential lookup. The SDK client accepts a token provider, a Google credentials object, or a skip-authentication setting, and the CLI takes none of the three.

Set up ADC for the script's environment instead. Locally, run `gcloud auth application-default login`. With a service account key file, point `GOOGLE_APPLICATION_CREDENTIALS` at its path. Don't supply the token as an Anthropic authentication token either, because `ant` can use that instead of your Google Cloud settings.